**Decision Guide: Which Get Environment Request Fits Your Platform?**

The Claude API's beta Get Environment endpoint fetches one environment by ID, and the request takes three forms. Choose by where you access Claude. In all three examples, two headers stay constant: `anthropic-version: 2026-10-21` and `anthropic-beta: managed-agents-2026-04-01`. The host, the credentials and the place of the workspace ID are what change.

**You call the Anthropic API directly.** Authenticate with your API key as a bearer token.

```bash
curl https://api.anthropic.com/v1/environments/$ENVIRONMENT_ID \
    -H 'anthropic-version: 2026-10-21' \
    -H 'anthropic-beta: managed-agents-2026-04-01' \
    -H "Authorization: Bearer $ANTHROPIC_API_KEY"
```

**You use Claude Platform on AWS.** The hostname contains your region, the request is signed with SigV4 (AWS request signing) using AWS credentials, and the workspace ID travels in a header.

```bash
curl https://aws-external-anthropic.$AWS_REGION.api.aws/v1/environments/$ENVIRONMENT_ID \
    -H 'anthropic-version: 2026-10-21' \
    -H 'anthropic-beta: managed-agents-2026-04-01' \
    --aws-sigv4 "aws:amz:$AWS_REGION:aws-external-anthropic" \
    --user "$AWS_ACCESS_KEY_ID:$AWS_SECRET_ACCESS_KEY" \
    -H "x-amz-security-token: $AWS_SESSION_TOKEN" \
    -H "anthropic-workspace-id: $ANTHROPIC_AWS_WORKSPACE_ID"
```

**You use Google Cloud (Anthropic managed).** The bearer token comes from `gcloud`, and both the project and the workspace ID are segments of the URL path.

```bash
curl https://claude.googleapis.com/v1/projects/$ANTHROPIC_GOOGLE_CLOUD_PROJECT/locations/global/workspaces/$ANTHROPIC_GOOGLE_CLOUD_WORKSPACE_ID/invoke/v1/environments/$ENVIRONMENT_ID \
    -H 'anthropic-version: 2026-10-21' \
    -H 'anthropic-beta: managed-agents-2026-04-01' \
    -H "Authorization: Bearer $(gcloud auth application-default print-access-token)"
```

| Platform | Credential | Workspace ID |
|---|---|---|
| Anthropic API | `$ANTHROPIC_API_KEY` as bearer token | not sent in the example |
| Claude Platform on AWS | SigV4 with access key, secret key and session token | `anthropic-workspace-id` header |
| Google Cloud (Anthropic managed) | `gcloud` access token as bearer token | URL path |